The last `compaction` block in a conversation is the one that reflects the final state of the prompt. Threshold compaction, a beta of the Claude Messages API enabled with the `compact-2026-01-12` header and a `compact_20260112` edit, writes a summary when input tokens reach the trigger, and a long-running conversation might go through this multiple times. Each resulting block carries a generated summary. The most recent one replaces the content prior to it with that summary.